`client.beta.organization.claude_tag.bundles.domains.list` in the Python SDK supports auditing a Claude Tag Bundle's domain entries (host allow and block rules) or locating an entry's ID. The response is a paginated list ordered newest first, and looping over it fetches further pages automatically.

```python
client = anthropic.Anthropic()

domains = client.beta.organization.claude_tag.bundles.domains.list(
    "capp_011CZkZjLP1cWxj5EtMmdgbq"
)

for domain in domains:
    print(domain.id, domain.match.hosts)
```

Hosts allowed by credentials are absent, so read the Bundle's credentials too. The Claude Tag API is beta and Claude Enterprise only.